Claude Tag, which is Claude as a Slack teammate, applies inheritance setting by setting, and two cases show the difference. For the on/off state, a channel may turn Claude on even though its workspace keeps Claude off. For instructions, whatever the channel stores is added to the workspace's instructions. In the Claude Tag API (beta, Claude Enterprise only), these two settings appear as `enabled` and `instructions` on workspace and channel objects.